Polling was the workaround: every minute, the developer of a ski-resort snow-report agent reran an event listing to see how far the run had got, and typed a separate command whenever he wanted to correct it.

For a running Claude Managed Agents session, the `ant` CLI has a beta command that replaces this loop:

```sh
ant beta:sessions connect <session-id>
```

It loads the transcript so far and then follows the session live. From the same screen he can send the agent a message, interrupt it, or allow or deny a tool call that is waiting for approval. The terminal view requires an interactive terminal.

One limit applies to finished work. If the session is archived, or its status is `terminated`, the view is read-only: yesterday's closed snow report can be read there, but no message can be sent to it.